**Q: I've maintained Claude Code mods for a while. What did 2.1.299 change for the `skill.prompt` and `session.append` hooks?**

Each hook got one addition in Claude Code 2.1.299. A mod's `skill.prompt` hook now receives more about the skill it is handling: the skill's frontmatter, its source, its plugin name and its file path. The `session.append` mod hook gained what the changelog calls a `queue` door. Through it, a mod can make the queue records written to the transcript differ from the prompt as it was actually sent.